**The same-user requirement in MCP URL mode elicitation**

URL mode elicitation lets a Model Context Protocol (MCP) server send a user to an external URL, for example to run an OAuth authorization flow with a third-party service. To prevent phishing, version 2026-07-28 requires that the server MUST ensure the user who started the elicitation request is the same user who completes the authorization flow. The starting user is the end-user accessing the server via the MCP client. Many methods can achieve this, and the best one depends on the specific implementation.